# Code review: a tool policy for a session in `auto` mode

A pull request for a TypeScript Agent SDK app adds an approval policy to an in-process MCP server. The session runs in `auto` permission mode, and the author wants Claude's deletions to reach the `canUseTool` callback.

```typescript
const deleteRecord = tool(
  "delete_record",
  "Delete a customer record by ID",
  { id: z.string() },
  async ({ id }) => ({ content: [{ type: "text", text: `Deleted record ${id}` }] })
);
const records = createSdkMcpServer({ name: "records", tools: [deleteRecord] });

const config = {
  ...records,
  tools: [{
    name: "mcp__records__delete_record",
    permission_policy: "always_ask" as const,
    org_max_permission: "ask" as const
  }]
};
```

**Comment 1: the name.** An `McpServerToolPolicy` entry has a required `name` and two optional fields, `permission_policy` and `org_max_permission`. The `name` must be the string passed to `tool()`, here `delete_record`. Drop the `mcp__records__` prefix.

**Comment 2: the ceiling.** `org_max_permission` is a per-tool limit set by an organization admin, with values `allow`, `ask` and `blocked`. In-process servers ignore it, so delete the line.

**Comment 3: the missing annotation.** In `auto` mode, the auto mode classifier can allow an `always_ask` call before the callback runs. `destructiveHint: true` sends Claude's calls to the callback. The `true` default listed for `ToolAnnotations` doesn't help, since Claude Code reads an unset hint as `false` for `always_ask` calls. Explicit setting is needed in `plan` mode as well.

The corrected pieces are the fifth argument to `tool()` and the policy list:

```typescript
{ annotations: { destructiveHint: true } }
```

```typescript
tools: [{ name: "delete_record", permission_policy: "always_ask" as const }]
```

Before merging, confirm Agent SDK v0.3.301 and Claude Code v2.1.301 or later, which the policy list requires.